# Handoff memo: taking over our Managed Agents webhook receiver

Welcome to the rotation. You now own the Flask service that receives webhooks from Claude Managed Agents. These are HMAC-signed POST requests that Anthropic sends us when a session or vault resource changes state. The service is written in Python with the Anthropic SDK.

**Do not search the repository for the endpoint definition.** It is not there, because Managed Agents has no programmatic endpoint-management API yet. The endpoint was registered in the Console under Manage -> Webhooks, and that is where you manage it.

**Secret rotation uses that page too.** The signing secret is the `whsec_` value that lets the SDK verify a delivery. When you need to rotate it, open Manage -> Webhooks in the Console.

**One event type pages a person.** A delivery of type `vault_credential.refresh_failed` carries the ID of the affected credential, and the handler forwards it to our own alerting helper:

```python
case "vault_credential.refresh_failed":
    alert_oncall(data.vault_credential_id)
```

If an alert reaches you, the value in it is `data.vault_credential_id`.

**Leave the body argument alone.** Our other routes read JSON with `.get_json()`, and this one looks inconsistent on purpose:

```python
event = client.beta.webhooks.unwrap(
    request.get_data(as_text=True),
    headers=dict(request.headers),
)
```

The signature check works on the body as Anthropic sent it. Parsing the JSON and serializing it again produces different bytes and breaks the MAC (message authentication code), so real deliveries would start failing verification. The same trap exists in Express, where `.json()` does the parsing. If the service is ever rewritten in another language, look up that SDK's `beta.webhooks.unwrap` binding and give it the raw body.